Model Context Protocol (MCP) is an open framework developed by Anthropic. In financial services, it enables agents to connect and interact with external tools, applications and data sources. Anthropic's financial services guide to building autonomous AI agents names MCP as one of the technologies that organizations in the sector can use to build such agents.